`quote-build`, the consumer of the claude-for-manufacturing intake form, keeps going with a stated caveat when certain fields are null. If a commercial term (`payment`, `freight`, `packaging` or `liability`) is null, it quotes against the plant's standard for that term, names the assumption on the exclusions list, and keeps the row in the missing register, the form's list of fields never stated. If `revision` is null on a line with a drawing, it quotes only with the revision named as unknown in the assumptions, again keeping the missing-register row. The intake form contract's example has one null term:

```yaml
packaging: null
```